**Once I submit a connector, is the request locked in?**

*Q: Total beginner with "Continue with Claude" for connectors. Do I just submit my connector in the Console and wait for an answer?*

Two things can interrupt that path in sign-up from your connector, the beta feature that offers **Continue with Claude** to people who add your connector.

The first happens after submission. If a change to your OAuth app starts a review, it cancels your open connector request, and you request it again when the app's review ends.

The second happens before submission. If your Claude Console organization has a data setting such as a customer-managed encryption key, zero data retention or HIPAA readiness, the Console doesn't let you submit connectors, and you contact Anthropic support instead.